Ingrid supports an internal tool that launches Claude Code with `CLAUDE_CODE_PROVIDER_MANAGED_BY_HOST` set. A developer reported that the certificate path he had put in his settings file no longer seemed to do anything after an update.

Claude Code 2.1.300, dated October 14, 2026, changed sessions that use `CLAUDE_CODE_PROVIDER_MANAGED_BY_HOST` so that they ignore certain variables when those appear in settings. The ignored kinds are CA-bundle, tool-proxy, git TLS and git config variables, and `SSL_CERT_FILE` is one example. The developer's entry falls in that group, so the behavior he saw is expected.

Claude Desktop is the exception. Under Claude Desktop, these variables are ignored only in project settings. Ingrid's first question for any similar report is whether the session runs under Claude Desktop and which settings file holds the variable.